The scheduling vendor for a piano tuning service handed over a passphrase-protected key file and a login address written as a numeric IP. The developer wants Claude to authenticate with them by signed token.

An `oauth2_jwt_bearer` credential in the Claude Tag API (beta, Claude Enterprise organizations only) fits, but neither item works as delivered. Besides `type`, its `auth` object requires four fields:

- `private_key`: secret, an unencrypted RSA private key in PEM format.
- `token_endpoint`: the HTTPS URL that exchanges the JSON Web Token (JWT), with no IP address, username, query, or fragment.
- `issuer`: the JWT's `iss` claim.
- `audience`: the JWT's `aud` claim.

The developer needs an unencrypted copy of the key and a login URL with a hostname, such as `https://login.example.com/oauth2/token`. Responses leave `private_key` out of `auth`.